**HIPAA readiness and features rated "No"**

HIPAA readiness on the Claude API does not extend to features marked "No" for HIPAA in the feature eligibility tables, and protected health information (PHI) must not be sent through them. Unless a feature's Details entry says otherwise, the API should not be counted on to block it. Some such requests may fail with a `400` error:

```json
{
  "type": "error",
  "error": {
    "type": "invalid_request_error",
    "message": "The requested features are not available for HIPAA-configured organizations: code_execution."
  }
}
```

The message lists the features that the API refused.